The Bitmovin plugin, listed in the Claude plugin marketplace on claude.com, teaches Claude how to integrate the Bitmovin Web Player SDK. Its listing names both v8 and Player Web X. The topics it covers are installation, DRM (digital rights management), ads, analytics, subtitles, patterns for React, Next.js and Vue, and common pitfalls.